`413 Request Entity Too Large` from Zoom Scribe fast mode, the synchronous transcription mode, likely means that a reverse proxy rejected the upload before the request reached the app. That is the diagnosis in the Scribe troubleshooting guide of the partner-built Zoom plugin (anthropics/knowledge-work-plugins). Its known deployment check applies when nginx fronts the app: raise `client_max_body_size` so that it matches or exceeds the server-side upload limit.